**Safe to recreate the user profile whenever link creation returns 404?**

*My handler treats a `404` from `POST /v1/user_profiles/{id}/action_urls` as "profile missing" and makes a new profile.*

That assumption holds only some of the time. On the Claude API, this call creates a Verification Portal enrollment link, and it answers `404` in two situations: it can't find the user profile ID in the path, or creating enrollment links isn't enabled for your organization. The status code is identical in both.

Check the ID first. If it's correct, the remaining explanation is that link creation isn't enabled for your organization, and creating another profile won't change that.